**Q: I thought an MCP `SamplingMessage` was just a role plus one text, image or audio block. A colleague says that's outdated. What changed?**

Your colleague is right. SEP-1577 (Sampling With Tools, created 2025-09-30) replaced that single interface in Model Context Protocol sampling with a union split by role:

```typescript
type SamplingMessage = UserMessage | AssistantMessage;

type AssistantMessageContent =
  TextContent | ImageContent | AudioContent | ToolUseContent;
type UserMessageContent =
  TextContent | ImageContent | AudioContent | ToolResultContent;

interface AssistantMessage {
  role: "assistant";
  content: AssistantMessageContent | AssistantMessageContent[];
}

interface UserMessage {
  role: "user";
  content: UserMessageContent | UserMessageContent[];
}
```

Tool calls belong in assistant messages and tool results in user messages. Either kind of message may hold one block or an array of blocks. The SEP is Final and historical, so the current MCP specification has the authoritative types.